`AskUserQuestion` is the tool that the `/claude-api latency-optimize` workflow uses to collect a user's restrictions. It makes one multiple-choice call, placed after the findings in its first reply, with up to four questions, and the first option of each is labelled "(Default)". Questions that the request already answers, or that the code settles beyond doubt, are left out. The call is skipped if the user wants documentation only or has gone away, and where the tool isn't available the workflow states the defaults and carries on.